**Timeline: what `rfq-to-quote` loads as an inquiry moves to a quote**

In Anthropic's Claude for Manufacturing plugin, the `rfq-to-quote` skill takes a request for quotation (RFQ) through numbered steps and four approval gates. It tells Claude which file to load at each stage.

**On arrival, steps 1 to 5.** The SKILL.md of `customer-inquiry-intake` is loaded. The handoff is defined by the shared contract `../../shared/contracts/intake-form.md`, which includes the fields `geometry_path`, `bid_decision_state` and `inquiry_state`. The chain then stops and waits for the customer, often for days.

**On return, step 2.** Customer answers re-enter at step 2, not step 5, and `customer-inquiry-intake` is again the skill to load.

**Step 6.** `data-consolidate` supplies routings, actuals and the backflush check. This step comes before step 7, because a current-revision routing makes the design a cross-check and not the basis.

**Steps 7 and 8.** `reference/design-step.md` governs the design work: the paths by which an internal model is built, the build itself, the integrity check and Gate 3, where the estimator confirms or declines the model. A second contract, `../../shared/contracts/geometry-estimate.md`, defines what step 7 outputs and what Gate 3 moves.

**Steps 9 to 11.** The SKILL.md of `quote-build` is loaded to produce the customer-facing quote and the internal cost-basis sheet.

**At every gate.** `../../shared/approval-gates.md` explains what a yes covers and how to say where the chain stopped.

**For the Sales page.** `../../shared/command-center.md` describes the Sales command-center page and why it is never a write. That page is an artifact the user places, and nothing is written to a system.